The automated helper at a regional airline copes well when a caller asks a simple, predictable question. It stumbles when someone phrases things loosely or asks something that could mean two different things. The engineer who maintains it wonders whether other teams hit the same limit and what they did.

The team behind Amazon Q in Connect, the customer service assistant of Amazon Connect, reasoned along these lines. According to Anthropic's case study, traditional AI works well for certain scenarios, but more complex interactions involving language nuances and ambiguous questions can benefit from more sophisticated AI capabilities. The team therefore needed a more sophisticated solution that could do two jobs: assist agents and serve customers directly. Amazon Q in Connect uses Claude for both, which lets organizations better support their agents and their customers when needed.